**Do files Claude produced for a user disappear when the chat is deleted?**

*We run Claude Enterprise, and I delete chats through the Compliance API. Say Claude built a spreadsheet for someone in a chat. Does it go away with the chat?*

Usually it does. In the unified Claude experience, almost all files that Claude gives a user are deleted together with the chat. Two exceptions apply. A file can outlive the chat when another chat or project in your organization also uses it. Age matters too: files that Claude gave before October 8, 2026, can remain, and the way the chat is deleted makes no difference for those. So for older chats and shared files, don't treat a successful chat delete as proof that the spreadsheet is gone.